**Worked example: booking a gas safety certificate through Claude**

Consider a person in the UK who wants a gas safety certificate, known as a CP12, and who has added the Checkatrade plugin to Claude.

The request is short. The person types a valid UK postcode and writes, in plain English, that they need a gas safety certificate. Nothing has to be registered first, because the plugin needs no account, sign-up or login.

A CP12 belongs to the group of common, straightforward jobs for which Claude can surface Checkatrade Express options, meaning jobs offered at a fixed price. The other jobs that the plugin's listing places in that group are boiler servicing and repair, central heating maintenance, and basic plumbing or electrical work. Had the person asked for a boiler service instead, the same route could have been available.

Suppose the person decides to book an Express option. Claude can guide the booking from beginning to end in three stages:

1. It collects the person's details.
2. It gathers the time slots that suit them.
3. It hands off to secure payment.

The person may also wonder who will carry out the work. According to the Checkatrade listing in the Claude marketplace, all tradespeople in the network have been background-checked, and their ratings come from real customers. That assurance is the listing's own claim.